A file called "2024 sales report" says more about its contents than one called "doc3", and Claude benefits from that clarity when it looks for information in a large project. Well-named files make it easier for Claude to understand the uploads and retrieve the right material. Descriptive naming is recommended for projects running retrieval augmented generation (RAG), which is included in the Pro, Max, Ultra, Team, and Enterprise plans.